**In testing, strict tool input always streamed field by field. Safe to design my handler around that?**

No, plan for two patterns. A strict tool on the Claude API is one whose definition sets `strict: true` so that its input follows `input_schema`. When you stream, that input can come one parameter at a time, as you saw, or all at once when the call ends. Your handler needs to work for both.

The timing of the block follows from this: the `tool_use` block starts when its first input is ready, so it won't open ahead of that input. Whole-call delivery happens, for example, in requests with a JSON output format and in requests that Inference hooks govern. Whichever pattern you get, run the call only after `message_stop` with the stop reason `tool_use`.